**`include_archived`**

`include_archived` is an optional Boolean argument of the `anthropic_beta_vault_credentials` data source, which lists a vault's credentials in the public beta Anthropic Terraform provider. It decides whether archived credentials are included in the results. Its default is `false`, so a block that omits the argument returns a list without archived credentials. Setting it to `true` brings them in.

```hcl
data "anthropic_beta_vault_credentials" "example" {
  vault_id         = var.vault_id
  include_archived = true
}
```